Building a modernization workflow in Claude Code becomes the easy part once Claude can reach all its inputs, according to Anthropic's September 2026 guide to preparing for AI-driven code modernization. Those inputs go on the file system or are exposed over MCP. They include the codebase and its documentation, the target end state, the certificate that defines correct changes along with any data sources or tooling it requires, and the promotion policy governing how changes reach production. The guide calls this collection the project's central knowledge base.